Kenji built a Model Context Protocol (MCP) server that triages bug reports by asking the connected app's model to classify them. It works in one client and does nothing useful in most others his users try.

His server depends on MCP Sampling (`sampling/createMessage`), which lets a server request LLM completions from the client. SEP-2577, a Final MCP proposal created on 2026-04-14, deprecated Sampling and explained the pattern Kenji sees: few clients supported it, although it had been available since the November 2024 specification. A correct implementation is complex, requiring human-in-the-loop approval, model selection logic, security considerations and, since SEP-1577, tool loop support.

Sampling keeps working during the deprecation period where clients support it. Kenji's durable fix is to have the server integrate directly with an LLM provider API for the classification step.